# Worked Example: Promise Return Types on the Zoom Video SDK for Web Stream Object

Many methods on `Stream`, the media operations object of the Zoom Video SDK for Web, return `ExecutedResult`. A smaller group returns explicit promises. This example uses the signatures in the API reference of the partner-built Zoom plugin (anthropics/knowledge-work-plugins) to show one remote participant's video and screen share.

```typescript
// stream is the Stream object, userId is a participant's user ID
const videoPlayer = await stream.attachVideo(userId, VideoQuality.Video_720P);
const sharePlayer = await stream.attachShareView(userId);
const image = await stream.screenshotVideo(userId);

await stream.detachShareView(userId);
const detached = await stream.detachVideo(userId);
```

The first call, `attachVideo(userId, quality, element?)`, attaches the video to the DOM and resolves to a `VideoPlayer`. The second, `attachShareView(userId, element?)`, also resolves to a `VideoPlayer`. `screenshotVideo(userId?)` returns `Promise<Blob>`, so `image` holds a `Blob`.

The two detach calls differ. `detachShareView(userId, element?)` returns `Promise<VideoPlayer>`, whereas `detachVideo(userId, element?)` returns `Promise<VideoPlayer | VideoPlayer[]>`. The variable `detached` can therefore be a single player or an array.

Some nearby methods return `ExecutedResult` instead: the canvas-based viewing pair `startShareView(canvas, userId)` and `stopShareView()`, along with `mirrorVideo(enable)` and `spotlightVideo(userId)`.

Processor methods supply the remaining promise types. `createProcessor(params)` resolves to a `Processor`, while `addProcessor(processor)` and `removeProcessor(processor)` both return `Promise<"">`. Their support checks, `isSupportVideoProcessor()`, `isSupportAudioProcessor()` and `isSupportShareProcessor()`, return plain booleans.